Referring to an uploaded PDF by its Files API identifier, `file_id`, is not possible everywhere Claude runs. One platform permits it only when the deployment is of the Hosted on Anthropic kind, and that platform is Microsoft Foundry. Three others take neither identifiers nor URLs and expect the PDF encoded as base64 in the request: Claude Models on Google Cloud (Google managed), Amazon Bedrock, and Amazon Bedrock (bedrock-runtime).